**Q: I'm porting a Zoom Video SDK app to Linux. Which call makes the SDK draw video into my window for me?**

No such call exists on Linux. According to the Zoom plugin's Linux Video SDK guide, found in the partner-built folder of Anthropic's knowledge-work-plugins repository, the Zoom Video SDK for Linux has no Canvas API, the interface through which the SDK does the rendering itself. The guide marks this as critical. The only rendering option on Linux is the Raw Data Pipe, which hands the application uncompressed YUV420 video frames. Developers must use that pipe and implement their own rendering, since there is no built-in rendering of the kind that Windows and macOS offer.